**Writing a cleanup script. Need the memory stores created last quarter, archived ones too. Do I filter client-side?**

The API can do that filtering for you. In Claude Managed Agents (beta), ListMemoryStores is `GET /v1/memory_stores`, and it accepts three filters: `include_archived`, `created_at_gte` and `created_at_lte`. Set `created_at_gte` to the start of the quarter and `created_at_lte` to its end, then use `include_archived` to bring archived stores into the results.

A memory store is workspace-scoped memory that persists across agent sessions, and an archived one still allows API reads and deletes, so your script can inspect and remove those as well. In Python or TypeScript these calls sit under `client.beta.memory_stores.*`, and the SDK adds the required `agent-memory-2026-07-22` beta header.